**We top up prepaid credits for the Claude API every few weeks, and accounting files each purchase as an invoice. Does that get our Linked billing app the invoiced treatment?**

No. For Linked billing, a beta feature of Claude Platform OAuth, invoiced billing describes how your organization pays Anthropic, and it has two parts: Anthropic invoices your organization for its API usage, and your organization doesn't buy prepaid credits. Since you buy credits, you don't match that description, whatever accounting calls the paperwork.

Your app therefore follows the standard route: you prove your domain, publish the app, and Anthropic reviews it. An organization that does have invoiced billing skips the domain proof and the review, although its app still starts in testing.